# Worked Example: A Tagging Job on Claude Haiku 4.5 and Claude Haiku 5.5

A catalog team sends 40,000 uncached Claude API requests a month. On Claude Haiku 4.5, each one uses 5,000 input tokens and 500 output tokens. Prices are in USD per MTok (million tokens), so the month totals 200 MTok of input and 20 MTok of output.

**Current bill.** Claude Haiku 4.5 charges $1 / MTok for base input and $5 / MTok for output: $200 + $100 = $300.

**Choosing the Haiku 5.5 tier.** Claude Haiku 5.5 has two price tiers set by prompt length.

| Per MTok | Haiku 4.5 | Haiku 5.5, prompts up to 100,000 tokens | Haiku 5.5, prompts over 100,000 tokens |
| :-- | :-- | :-- | :-- |
| Base input | $1 | $0.10 | $0.50 |
| 5-minute cache write | $1.25 | $0.125 | $0.625 |
| 1-hour cache write | $2 | $0.20 | $1 |
| Cache hit or refresh | $0.10 | $0.01 | $0.05 |
| Output | $5 | $0.50 | $2.50 |

The cache rows cover writing a prompt prefix to the prompt cache and reading it back, which this job does not do. Its short prompts fall in the lower tier.

**Adjusting the counts.** Claude 4.7 and later models, along with Claude Mythos Preview, use a newer tokenizer that yields roughly 30% more tokens for identical text, while Claude Sonnet 4.6 and earlier models keep the previous one. Applying 30% gives 260 MTok and 26 MTok, or $26 + $13 = $39. The real increase depends on content and workload shape, so $39 is an estimate.

**A threshold to watch.** An 80,000-token prompt under the older tokenizer becomes about 104,000 tokens after a 30% increase, which would land in the upper Haiku 5.5 tier.